Midway through Anthropic's review of a renamed hiking-map app, the team realizes that it needs one more login callback for a new web client. An older callback points to an authentication vendor's domain that the team never proved, and they worry that editing the list will force them to prove it.

During a review of a Sign in with Claude OAuth app, any change to redirect URIs (the addresses that the browser returns to after sign-in) needs the homepage on a proven domain. Each new URI must also be on a proven domain unless it's local, meaning `localhost`, `127.0.0.1`, or `[::1]`.

Redirect URIs that are already registered need no proof, so the vendor's address can stay as it is. A domain becomes proven through a DNS TXT record that the Claude Console supplies. Sign in with Claude is a Beta Service.